A peer tutor who coaches first-years on reading opinions wants to know what her tutees will actually be asked when they practice alone between sessions.

In every mode, the case-brief skill in the law-student plugin of anthropics/claude-for-legal tells Claude to ask what the student already got from reading: the facts, the issue and the holding as they understand it. It provides the blank template in the student's preferred format. It asks pointed follow-ups on whichever section is thin, such as "What were the key facts the court actually relied on?" or "What's the narrow issue vs. the broader question?" It also flags confused or wrong understandings by comparing them with the opinion: "You said the holding is X. The court's actual language is closer to Y. Which one is the rule you'll carry into your outline?"